Token counting, offered on the Claude API as `messages/count_tokens`, carries two status labels. Its release status is stable. Its zero data retention (ZDR) status is eligible, with the qualification that restrictions apply to Covered Models. The feature itself determines how many input tokens a message contains before the message is sent to Claude.